Telling archived agents apart from the rest in a list of Claude Managed Agents on Amazon Bedrock comes down to one value per item. A date-time there means the agent was archived at that moment, and null means it is not archived. In responses from the beta `GET /anthropic/v1/agents` endpoint, the field carrying this value is `archived_at`.